**Is there a time limit on cloning?**

*I figured a slow clone would just delay the session however long it takes. Our biggest repo sometimes never starts, though.*

There is a limit. On a Claude Code self-hosted runner (public beta on Team and Enterprise plans), a session fails to start if a clone or a fetch takes over 30 minutes. It applies to fetches as well, so a clone you supplied ahead of time isn't exempt. To shorten the download for a large repository, pre-warm it: place a clone at `<base-dir>/<repo-owner>/<repo>`, where a runner with no `checkout` hook keeps its own. Build it without `--depth`, because with a full clone each session downloads only the commits the clone lacks.